Telling a Claude 4.6 or later model where its streamed answer stopped takes two sentences in a user message. The Python snippet below inserts the saved partial text into that message, which then goes into the `messages` list of a new Messages API request:

```python
continuation = {
    "role": "user",
    "content": f"Your previous response was interrupted and ended with {previous_response}. Continue from where you left off.",
}
```

Here `previous_response` holds the content received before the interruption. This wording is the sample continuation prompt for stream recovery. It isn't meant for interrupted streams that used structured outputs or strict tools, which are discarded and re-sent.